**Which model should advise my agent in Claude Managed Agents if I have no strong preference? Any catch?**

Claude Opus 5.6 (`claude-opus-5-6`) is the default choice for the advisor, the model that a session's primary thread consults mid-turn for guidance.

The catch is visibility. Claude Opus 5.6 is a redacted advisor: your agent reads the full advice server-side, while your client receives only this as the message content:

```json
[{"type": "redacted"}]
```

Your event logs will therefore show that advice was delivered without showing what it said. One exception to the default applies in the Managed Agents beta: an agent on Claude Fable 5.2 or Claude Mythos 5.2 accepts only `claude-fable-5-2` or `claude-mythos-5-2` as its advisor, so `claude-opus-5-6` isn't valid there.